Enterprise Frontier Safeguards (EFS, in beta) requires different roles to apply depending on the cloud. On Claude Platform on AWS, the applicant needs the Claude Console's Admin role, selected when signing in from the AWS Console. On Claude Models on Google Cloud (Anthropic managed), the applicant needs `roles/claude.admin` on the Google Cloud project whose Claude organization applies. Both platforms add the Organization Admin role in each Claude organization already linked in the Verification Portal.